**I'd like the agent to work on our GitHub repo during a Managed Agents session. How do I get the code in there, and where does it land?**

Add a `github_repository` entry to the `resources` array when you create the session. In Claude Managed Agents (beta), this entry requires `url` and `authorization_token`. A `checkout` object picks what to check out, such as a branch:

```json
{
  "resources": [
    {
      "type": "github_repository",
      "url": "https://github.com/owner/repo",
      "authorization_token": "ghp_...",
      "checkout": { "type": "branch", "name": "main" }
    }
  ]
}
```

The location comes from the optional `mount_path`. Leave it out and the repository mounts at `/workspace/<repo-name>`, which is `/workspace/repo` for this example. Omitting `checkout` gives you the repository's default branch.